After a month of promoting a new episode, a podcast producer has several questions. Did interest rise or fade over the weeks? Where do the people who clicked live, were they on phones or computers, and which sites sent them? Her co-host also wants the underlying records to study separately.

If her short links are in Linkly, the link-management and analytics platform, the Linkly connector for Claude can read the click analytics that address each question. Time-series data shows clicks over time. Breakdowns are available along three dimensions: country, device and referrer, the referrer being the place a click came from. Raw exports supply the click records for her co-host. She reaches these analytics by connecting Linkly to Claude, and they come from within her authenticated Linkly workspace.